**Briefing: The Glean Plugin for Claude**

*What it is for.* The Glean plugin appears in the Claude plugin marketplace on claude.com. It has three stated uses: searching a company's knowledge, chatting with Glean Assistant, and discovering and using the skills and connected tools that are available to the organization.

*Where it runs.* The plugin runs on the user's own computer.

*What it contains.* Its parts fall into three groups: six skills, six agents and two hooks.

The six skills are catch-up, code-owners, codebase-context, find-examples, find-expert and glean_run. Five of them address a named kind of question, such as what happened during an absence or who maintains a piece of code. The sixth, glean_run, has a broader job: it discovers Glean skills for enterprise app tasks and runs them.

The six agents are activity-analyzer, codebase-navigator, doc-reader, enterprise-searcher, meeting-analyzer and people-finder. Each name points to the material that the agent works on, which is, in order, user activity data, internal code repositories, enterprise documents, enterprise knowledge in general, meeting transcripts and people.

The two hooks are components tied to a particular moment. PreToolUse runs before a tool call, and SessionStart runs when a session starts.

*A detail to keep straight.* Among the skills, only glean_run is written with an underscore. The other five skill names and all six agent names use hyphens, and the two hook names are written as joined, capitalized words.